**Where to find example agents for the Claude Agent SDK**

Developers who want to see example projects before writing their own agent can look at a published set of demo apps made for local development. Each is an example agent built on the Claude Agent SDK, the library for embedding Claude Code's agent in an application the developer runs. They are hosted on GitHub at https://github.com/anthropics/claude-agent-sdk-demos, in the repository named `anthropics/claude-agent-sdk-demos`.